The smallest useful Claude API call in Rust names a model, supplies a user message and sets `max_tokens`. With Anthropic's beta SDK, import `anthropic::Client` and, from `anthropic::types::messages`, the types `MessageCreateParams` and `MessageParam`. Below, the final argument `16000` is `max_tokens`, and `client` is a `Client` created earlier in an async function. Once the awaited request returns, the answer's text is read with `message.text()`.

```rust
let params = MessageCreateParams::new(
    "claude-opus-5-6",
    [MessageParam::user("What is the capital of France?")],
    16000, // max_tokens
);
let message = client.messages().create(&params).await?;
let reply = message.text();
```